Priya runs marketing for a trade association. She wants two lists for next week's online conference: everyone who signed up, and the people in the keynote session. Her developer turns to the Zoom Events API reference in the partner-built Zoom plugin for Claude, the file `skills/rest-api/references/events.md` in the anthropics/knowledge-work-plugins repository. Its Registrants tag holds two operations, both GET, on the base URL `https://api.zoom.us/v2`:

```
GET /zoom_events/events/{eventId}/registrants
GET /zoom_events/events/{eventId}/sessions/{sessionId}/attendees
```

The first call, `getRegistrants`, needs only the event ID and lists the event's registrants. The second, `getSessionAttendeeList`, also takes a session ID and lists that session's attendees. Because Zoom defines scopes per operation, the developer checks the API Hub page for each call before building.